A university using Claude for Education starts with certain capabilities switched off. Unless its Primary Owner (the person designated to manage accounts and their data) has gone to Anthropic support to request and enable access, three items remain unavailable. The capabilities in this default-off state are the Audit Log, Thumbs Feedback and Primary Owner Data Exports.